Writing your own code to catch a declined Claude request and try another model may be unnecessary with the Anthropic SDK. A decline is marked by `stop_reason: "refusal"`, and for beta Messages calls the SDK ships an interceptor that resends such a request to a fallback model automatically. Keep handling refusals when you stream, since a streamed refusal can reach your code without a second attempt even if a fallback model is left. The feature is the refusal-fallback middleware, and you must register it for it to run.